**Q: Is there somewhere I can track how many bugs Anthropic has found with Claude and passed on to open-source projects?**

Anthropic's coordinated vulnerability disclosure dashboard serves that purpose. It is a running count of the vulnerabilities that Anthropic has found with Claude and reported to open-source maintainers. Alongside the count, the dashboard includes identifier records and a disclosure ledger. Anthropic's page for it is titled "Anthropic's coordinated vulnerability disclosure dashboard" and is dated May 22, 2026. The count covers findings that were both made with Claude and reported to the maintainers of open-source software.